**Which files do you write to configure a tunnel stack?**

After the Compose file exists, an engineer deploying a Claude Enterprise MCP tunnel with Docker Compose still has two components to configure, and each reads its own file. Proxy settings such as routes and TLS paths go in `config/mcp-proxy.yaml`. Tunnel client settings such as the tunnel ID and server names go in `config/tunnel-client.yaml`. Both paths are relative to the deployment directory. Once the files are saved, give them mode 644 by running `chmod 644 config/*.yaml` from that same directory.